Nikhil, the Owner of a nonprofit's Claude Team organization, has just received a long string starting with `workspace_` from his Slack admin. He needs to know where it goes and who will be paying once Claude is in Slack.

The string is a pairing code for Claude Tag, which is Claude working in Slack channels on Team and Enterprise plans. It works once and expires 15 minutes after it was issued, so he should use it right away:

1. Open `claude.ai/admin-settings/claude-tag`.
2. Put the code in the **Paste the pairing code** field.
3. Check that **Connected to** and the workspace name appear under the field, which shows that the code was accepted.
4. Click **Pair workspace**.

The setup page then moves to the next step that applies. From that connection on, Claude usage in the Slack workspace is billed to Nikhil's Claude organization.